A payer reviewer who sees "Validating procedure codes via CMS Fee Schedule..." followed by "CPT/HCPCS codes validated via CMS Fee Schedule - [N] codes checked" is watching one of four before-and-after message pairs. The other three surround the connector calls: NPI for provider verification, ICD-10 for diagnosis code validation and CMS Coverage for policy search. These notifications are shown during execution of `prior-auth-review-skill`, the prior authorization skill in Anthropic's GitHub repository anthropics/healthcare.